Creating a Grafana datasource and checking the health of datasources are two jobs with their own tools in a plugin for Claude. The health check is `check_datasources_health`, and creation is `create_datasource`. Both are on the tool list of the Grafana MCP Server, an MCP server that the Claude marketplace on claude.com lists and that a user adds through the "Add to Claude" link on its page.